**Q: New to embeddings here. I'd like developers to type "where do we parse dates" and land on the right function. Is there a model made for source code?**

Yes. Voyage AI's `voyage-code-4` is the latest-generation text embedding model optimized for code retrieval and agentic coding applications. An embedding turns text into numbers so that semantic similarity can be measured, which is what your search needs.

The model has a 32,000-token context length. Its vectors have 1024 dimensions by default, with 256, 512 and 2048 as alternatives. If you run into `voyage-code-3`, that is the previous generation.

With the `voyageai` Python package:

```python
import voyageai

vo = voyageai.Client()
snippets = ["def parse_date(s): ...", "def send_email(to): ..."]
result = vo.embed(snippets, model="voyage-code-4", input_type="document")
```